The `bedrock-runtime` endpoint is the Amazon Bedrock endpoint that serves Claude models through two AWS APIs, `InvokeModel` and `Converse`. Its encoding is AWS event-stream encoding. A call to Claude through this endpoint differs slightly from a direct call to the Claude API. Anthropic's client SDKs support Bedrock, and an AWS SDK such as `boto3` can also be used directly.